On Monday, a product manager could ask Claude Desktop to look up competitor launch dates. After the platform team changed a policy, the lookups disappeared from both the Claude tab and the Code tab. Her company connects Claude Desktop on third-party (3P) through the Claude apps gateway, with the Anthropic API as the upstream provider.

With the Claude apps gateway, Web Search depends on the gateway's upstream provider and its settings. When the upstream is Google Cloud's Agent Platform, Microsoft Foundry or the Anthropic API, Web Search works, with one exception: a gateway policy that holds settings under `code` turns Web Search off in the Claude and Code tabs.

The platform team should therefore check whether the changed policy now has settings under `code`. An Amazon Bedrock upstream is a separate case that calls for the built-in web search.